One pull request can cost more in total than the cap configured for Claude Code's PR Steward, for three reasons. Spending can run past the figure before PR Steward stops. Anyone with write access who restarts PR Steward gives it the whole amount again. And when work on that pull request lasts longer than about a week, PR Steward can open a new cloud session, which restores the whole amount too. The setting in question is the repository's spend cap, which stops PR Steward on the pull request that reached it.